**My folder is connected. Now how do I tell Claude that this one task should happen on my computer and not in the cloud? Is there a special command?**

No special command is needed. In a Claude Code project (Projects is in public beta), with the folder already available through Remote Control, you have two ways to ask from the project conversation:

- Open the **+** menu, choose **Work locally**, and write what you want done. In the Claude desktop app, the option is named **Work in a local folder**.
- Skip the menu and say it in your message, for example "Run the tests against my local database, and do this on my computer."

Claude may then show a card asking you to allow the folder before the thread starts working in it.